**Building a lookup table of evaluation shapes. What goes in the rows where the server isn't judging the call under `auto`?**

Two short rows cover the fixed policies in Claude Managed Agents. For these, the `evaluation` object on a tool-use event holds only the policy type:

| `evaluation` | Top-level `evaluated_permission` | What happened |
|---|---|---|
| `{"type": "always_allow"}` | `"allow"` | The call ran. |
| `{"type": "always_ask"}` | `"ask"` | The call is paused for your approval. |

Neither shape has the nested determination or `reason_code` that the `auto` form adds. Add a footnote for custom tools, which your application executes: on an `agent.custom_tool_use` event, `"allow"` means the call is yours to run, so it has not necessarily run yet.